**Do Transcripts in my EFS bucket stay there forever?**

*It's our bucket, so I figured Transcripts and Safety Case files pile up until we remove them. And our own review responses surely aren't touched?*

They expire, and that includes your responses. On Claude Platform, the setup file for customer-owned storage in Enterprise Frontier Safeguards (EFS, in beta), which you get from the Claude Console, contains lifecycle rules for these files. The rules cover Transcripts under `transcripts/`, Safety Case files under `review-cases/`, `review-summaries/`, and `review-notices/`, and the responses that your team writes under `review-responses/`. Each kind is expired once the number of days set for it has passed.